**`groups_jsonpath` in the Claude apps gateway**

`oidc.groups_jsonpath` is an optional key in `gateway.yaml`, the configuration file of the Claude apps gateway. It reads a developer's groups from a list of objects in the sign-in token and is set in place of `groups_claim`. It fits an identity provider (IdP) that sends roles as a list of objects, for example one entry per application. Every gateway replica must run v2.1.331 or later, because an older gateway fails to boot when the key is present.